**`BetaSessionWorkData`**

`BetaSessionWorkData` is the work data for session work items in the Claude API's beta Environments reference. It is used when a work item represents a session that needs to be executed in a self-hosted environment. The object has two fields:

```
type: "session"
id: string
```

`type` states the kind of work data, and `id` holds the session identifier, of the form `session_...`.